**Four retries, five status codes, one hour of caching**

Only five HTTP statuses earn another attempt in this Zoom meeting creation flow: 429, 500, 502, 503 and 504, under these settings:

```ts
{ retries: 4, baseMs: 300, maxMs: 5000 }
```

Once a meeting is created, the circuit breaker gets `recordSuccess()`, the result is stored under the idempotency key with a 3600-second lifetime, and `meeting.created` is published. If the call ultimately fails, the breaker gets `recordFailure()` and the exception propagates to the caller. These are the rules of `createMeetingCommand`, a TypeScript example in the partner-built Zoom plugin in anthropics/knowledge-work-plugins.